**I want Claude to debug my web app, so it needs the console and network logs. They ship switched on, right? And I may as well turn on the other extras too?**

No on both counts. In the browser use tool (`browser_toolset_20260801`), four member tools are disabled by default and show up only after you enable them: `read_console`, `read_network`, `javascript_exec`, and `file_upload`. A plain entry in `tools` gives Claude the other 27.

For your debugging task, enable `read_console` and `read_network`. Treat the other two differently. One of the security precautions for browser use is to leave `javascript_exec` and `file_upload` disabled unless you need them, since any page Claude visits can contain text written to manipulate it.